**Q: I maintain many Claude prompts and don't want to add markup blindly. Which ones gain the most from XML tags?**

Four situations stand out for XML tags, the paired labels such as `<docs>` and `</docs>` that delimit a block of text:

- The prompt includes a large amount of context or data, such as 20 pages of sales records.
- It contains multiple distinct types of content, such as code to debug alongside documentation.
- You want the boundaries between its sections to be obvious.
- It interpolates content that Claude might confuse with your instructions.

Start with the prompts that match one or more of these. Simple prompts are a lower priority, since adding tags to them might not bring dramatic improvements.